Network policy is handled by two tools when Claude works with sprites, the hardware-isolated, persistent Linux computers described in the Claude marketplace. As their names indicate, one is a get operation and the other is an update operation. Both share the prefix `policy_network_`, giving `policy_network_get` and `policy_network_update`, and both come from the Sprites MCP server.